Lucía freelances for two agencies and belongs to both of their organizations in Claude Desktop. One morning she typed a brief into a window that was still loading, changed accounts to the other agency's organization in a second window, and came back to an empty text box and a notice.

That behavior came with Claude Desktop v6.28899.2 (2026-11-19). Text typed while a page is loading is cleared if the person switches organization in another window. A first message that is waiting to send isn't sent, and a notice says so. Lucía's brief had to be typed again. To avoid the loss, she can switch organization first and type afterward, or hold off on the switch while a loading page has text in it.